Suppose an application uses Claude Sonnet 4.6 on Amazon Bedrock (bedrock-runtime) and needs a prompt's token count before sending it. The model is one of four that support token counting on that platform, along with Claude Haiku 4.5, Claude Opus 4.5 and Claude Opus 4.6. The count is obtained through an API that belongs to Amazon Bedrock, and its name is `CountTokens`.